Who approves an implementation plan depends on risk: the engineer handles routine changes, and a tech lead or architect takes whatever the organization has classed as higher risk. A log keeps the plan, every revision and the name of the person who accepted it. No files can be edited by Claude before that acceptance, so the design gets reviewed while no code yet exists. Anthropic's "The AI-native SDLC playbook" lists these points as the governance considerations for Claude Code plan mode in its Build stage.